**Q: I'm new to patent work. When does the ip-legal invention screen say a disclosure has probably already cost us the patent?**

The `/ip-legal:invention-intake` skill in Anthropic's claude-for-legal repository marks an invention 🔴 "likely barred" in two situations. The first is when it was publicly disclosed, sold or offered for sale in the US more than 12 months ago, because the one-year grace period under 35 U.S.C. § 102(b) has run. The second is any public disclosure, anywhere, before filing. According to the skill, the EU, China, Japan and most countries outside the US apply an absolute novelty bar, so if the business cares about foreign rights, such a disclosure is potentially fatal even when the US is still open.